Who decides when a website-monitoring agent asks permission on a Sunday? On weekdays an engineer at the hosting agency answers the prompts. For weekends, a teammate proposes a function that simply returns true.

In Claude Managed Agents (beta), the decision on a paused tool call is code that the developer writes. The function receives the tool's name and its input, which in C# is an `IReadOnlyDictionary<string, JsonElement>`, and it either asks a person or applies the developer's own rule. Never allow every paused call. When no one is watching the run, deny:

```csharp
bool Approve(string name, IReadOnlyDictionary<string, JsonElement> input)
{
    if (!engineerOnDuty) return false; // unattended run: deny
    return AskEngineer(name, input);
}
```

`engineerOnDuty` and `AskEngineer` belong to the agency's app. The returned value becomes the `Result`, `"allow"` or `"deny"`, of a `BetaManagedAgentsUserToolConfirmationEventParams` sent to the session.